**Reading a combined `client.beta.agents.update` call argument by argument**

`client.beta.agents.update` accepts several clearing instructions in one Python request to Claude Managed Agents (beta):

```python
cleared_agent = client.beta.agents.update(
    agent.id,
    description=None,
    metadata={"team": None},
    multiagent={"type": "multiagent_20261001", "workflows": None},
)

print(f"Description: {cleared_agent.description}")
```

`description=None` clears the description. `metadata={"team": None}` deletes the `team` key while other keys are preserved. The `multiagent` argument sets `workflows` to null, which restores its default and so turns dynamic workflows on. Fields that the call omits keep their values.